An image block is not valid content for `ToolError`, the class that a tool's `run` function throws to report a failure in the Anthropic TypeScript SDK's beta tool helpers. The Claude API rejects a tool error result unless it holds a string or text blocks. To show the model a picture of what went wrong, such as a screenshot, return the image from `run` and throw nothing. With `result.screenshot` holding base64 PNG data from the application's own capture code:

```typescript
return [
  {
    type: "image",
    source: { type: "base64", data: result.screenshot, media_type: "image/png" }
  }
];
```